# New Skill or Existing Skill: How skill-creator's Baseline Run Differs

In the skill-creator skill from anthropics/claude-plugins-official, every test case is run twice: once by a subagent that has the skill, and once by a baseline subagent given the same prompt for comparison. The baseline depends on the situation.

| | Creating a new skill | Improving an existing skill |
|---|---|---|
| Baseline | No skill at all; no skill path is given | The old version of the skill |
| Preparation | None described | Snapshot the skill before editing, then point the baseline subagent at the snapshot |
| Baseline output folder | `without_skill/outputs/` | `old_skill/outputs/` |

The snapshot is taken with:

```
cp -r <skill-path> <workspace>/skill-snapshot/
```

Everything else is shared. Both subagents for a test case are spawned in the same turn, never with-skill first and baseline afterwards, so that the runs finish at about the same time. The with-skill subagent is told the skill path, the task prompt, any input files (or "none") and which outputs to save, and it writes to `<workspace>/iteration-<N>/eval-<ID>/with_skill/outputs/`.

The workspace is `<skill-name>-workspace/`, created as a sibling of the skill directory. Inside it results are grouped by iteration (`iteration-1/`, `iteration-2/`), with one directory per test case in each iteration (`eval-0/`, `eval-1/`). Claude creates these directories as it goes rather than all upfront.

Each test case also gets an `eval_metadata.json` containing `eval_id`, `eval_name`, `prompt` and `assertions`; the `assertions` list of checks may be empty for now. The eval should carry a descriptive name based on what it tests, not just "eval-0", and that name is used for the directory too. When an iteration brings new or modified prompts, these files have to be created for each new eval directory instead of being assumed to carry over.